Users who manage Claude API workloads do so in Claude Console organizations, while users who chat and store content do so in claude.ai organizations. Organizations of both kinds can be linked to a single top-level container that centralizes identity, called the parent organization. One parent organization with its linked organizations makes up a Claude Enterprise tenant.